A client that sends both credentials, an API key and a Linked billing customer's OAuth access token, gets the key's behavior from the Claude API. The key wins and authenticates the request, so the token's restriction to billing a single customer doesn't apply. One exception exists: on the Models endpoints the request can be refused. Linked billing belongs to Claude Platform OAuth, which is in beta, and this case arises where `ANTHROPIC_API_KEY` is set beside the token.